**Each of my test cases starts from a PDF that Claude has to summarize. I tried putting it on the first trace turn. Is that the right place for the hill-climbing report?**

Input artifacts belong on the case's row in `results.jsonl`, the file with one line per case per rep in the `/claude-api hillclimb` eval workflow. Add an `attachments` list to the row:

```json
"attachments": [{"kind":"pdf","ref":"baseline/inputs/case_3.pdf","alt":"source doc"}]
```

`kind` gives the type, `ref` is the file's path relative to the flow root, and `alt` is an optional label. The full report viewer renders the PDF above the first user turn of that case's transcript. Attachments on trace turns are for outputs, and the lite report doesn't render artifacts at all.